A university webmaster keeps an old Perl application alive and must tell the department whether to rewrite it or switch to something that already exists. He also doubts automated security scans because of false alarms.

The code-modernization plugin for Claude Code was tried on AWStats (Perl, about 43,000 lines), targeting Python and FastAPI. It produced 88 rules (2 critical) and a six-phase plan that kept replacing AWStats with an existing product open as the alternative. Its security scan confirmed 48 findings, 9 of them high, and 7 of those sat in an optional module that runs as root. It refuted 14 of 62 candidates as false positives. The plugin's scan of a legacy system is `modernize-harden <name>`, which comes with a reviewed patch that he would apply himself.